# Troubleshooting Claude Cowork in the Legacy Interface (Team and Enterprise)

The legacy Claude interface is the one whose message box shows separate **Chat** and **Cowork** options. These entries cover problems that Team and Enterprise members may meet there.

**My request didn't start as a Cowork task.** In the legacy interface, select **Cowork** before describing the task. Only the Claude in Chrome side panel skips this step. Where chat and Cowork are combined, no selection exists: a conversation begins as a chat and moves to the cloud when it needs to run code or work with files.

**Cowork isn't available on the web or on my phone.** On Enterprise plans, an owner needs to turn on **Cowork in the cloud** first. On Team plans, Cowork on web and mobile is in beta.

**My project won't run a Cowork session outside the desktop app.** Check whether the project is tied to a local folder. On Team and Enterprise plans in the legacy interface, such a project supports Cowork sessions on desktop only.

**Claude won't click, type, or navigate my screen.** This feature is computer use, and several conditions can block it:

- In the legacy interface on these plans, it doesn't work in tasks started with the **Cowork** option.
- On Team and Enterprise plans it is in beta and works once an owner turns it on. Some of these organizations don't have it. It is also available on Pro, Max, and Ultra plans.
- It runs on macOS and Windows, not Linux.
- Claude Desktop has to be open.